Sane timeout and retry handling is the reason to receive Claude Managed Agents events through the SDK instead of writing your own HTTP poll loop. In a homemade Python loop, a trickling response can block a call indefinitely even with a timeout configured. The Python SDK's `beta` namespace supplies the recommended alternatives: `client.beta.sessions.events.list()` and `client.beta.sessions.events.stream()`.